**`output.file_id` for Skill-generated files in Python**

`output.file_id` holds the ID of a file that an Agent Skill generated during a Claude Messages API call. Reaching it in the Python SDK takes a loop over `response.content` and two type checks: the block must be a `bash_code_execution_tool_result`, and its `content` must be a `bash_code_execution_result`. Each `output` in `block.content.content` then exposes the ID. The code parses the result types that current code execution tool versions return.

```python
file_id = None
for block in response.content:
    if block.type == "bash_code_execution_tool_result":
        if block.content.type == "bash_code_execution_result":
            for output in block.content.content:
                file_id = output.file_id
```